`protocolEra` and `modernLogLevel` are per-server fields in an MCP Inspector catalog, the Inspector's server list file. `protocolEra` accepts `legacy`, `auto` or `modern` and defaults to `legacy`. `modernLogLevel` is the per-request log level stamped on modern connections. Its default is `debug`, and it can also be `off`. Legacy connections ignore `modernLogLevel`.

```json
{
  "type": "http",
  "url": "https://api.example.com/mcp",
  "protocolEra": "modern",
  "modernLogLevel": "info"
}
```